**A managed settings file that is present but has no effect**

When `managed-settings.json` or another managed settings source is in place yet Claude Code isn't applying it, a higher-precedence managed source may be active. Since version 2.1.243, released August 25, 2026, sources passed over for that reason have been listed for the user to see. Run `/status` and look at the `Skipped sources` line.